# Briefing: config and input types for Claude's browser tools

The Claude beta Messages API reference gives tools in its `browser` toolset separate named types for separate jobs. An input type describes what a call to the tool carries. A config type holds that tool's config overrides.

Config objects are defined per tool, and each name is formed from the tool it serves. Five of them are:

- `BetaBrowserNavigateConfig`, the overrides for `navigate`
- `BetaBrowserReadConsoleConfig`, the overrides for `read_console`
- `BetaBrowserNewTabConfig`, the overrides for `new_tab`
- `BetaBrowserMouseMoveConfig`, the overrides for `mouse_move`
- `BetaBrowserMiddleClickConfig`, the overrides for `middle_click`

Two input types come with a default that applies when something is left out.

The first is `BetaBrowserNavigateInput`, used by `navigate`. That tool opens a URL or moves back, moves forward or reloads in history. The protocol part of the URL may be omitted, and it then defaults to `https://`.

The second is `BetaBrowserReadConsoleInput`, used by `read_console`, the tool that returns a tab's console output. It defines just one field:

```
tab_id: optional string or null
```

This field names the tab to act on. A call that omits `tab_id` is applied to the active tab, and a call that supplies it is applied to the tab with that identifier.